**I've got ten minutes between customers. Any quick Claude lessons for a small business owner?**

The Claude Academy collection "Claude for small business" includes six short tutorials, each 4 to 7 minutes long:

- "Getting started with Claude" (5 min)
- "Get started in Claude Cowork in three steps" (4 min)
- "Choosing between Claude Cowork or Chat" (5 min)
- "Choosing a Claude model for knowledge workers" (7 min)
- "Getting started with connectors" (4 min)
- "Intro to Projects" (7 min)

Any one of them fits a ten-minute gap, and the two 4-minute tutorials fit together with time to spare.